**Drill order in the law-student flashcards skill**

The `--drill` mode of `/law-student:flashcards`, a skill in the law-student plugin of Anthropic's claude-for-legal repository, picks cards in a set priority order. First come cards where `next_review <= today` and whose bucket, the card's progress level, is not mastered. New cards that the student has not yet attempted come second. When nothing is due and nothing is new, the skill has Claude ask whether the student wants to review mastered cards, which guards against decay.